**Q: I'm new to this, and my manager asked me to get our Zoom SDK upgraded. What should I find out before starting the upgrade workflow in the Zoom plugin for Claude?**

Gather four inputs, which the SDK Upgrade Workflow in the partner-built Zoom plugin (anthropics/knowledge-work-plugins) requires:

1. **Product and platform**, such as `Meeting SDK Android`, `Video SDK iOS` or `Contact Center Web`.
2. **Current version in production**, for example `6.3.1` or `2.1.0`.
3. **Target version**, which is usually the latest stable release from Zoom's changelog.
4. **Critical features in use**, such as custom UI, raw data, recording, chat, live transcription or token flow.

The last input matters later in the process, because the critical features a customer uses are part of what gets validated at each stage of the upgrade.